**`NonBeta.MessageCreateParams` (Anthropic C# SDK)**

`NonBeta.MessageCreateParams` refers to the request class of the non-beta Claude Messages API, reached through a namespace alias that the file declares itself. The alias points at `Anthropic.Models.Messages`, while `Anthropic.Models.Beta.Messages` is imported normally. With that arrangement, `MessageCreateParams` written without a qualifier is the beta class. The alias is needed only in files that use both families of types.

```csharp
using Anthropic.Models.Beta.Messages;
using NonBeta = Anthropic.Models.Messages;
// MessageCreateParams         -> beta
// NonBeta.MessageCreateParams -> non-beta
```